**Q: I spotted SpotDraft in the Claude marketplace. What does it actually do?**

SpotDraft is a plugin that connects Claude to your SpotDraft workspace, so you can work with your contracts from within Claude. Its marketplace listing describes it in one line: "Search, review, and manage contracts from your SpotDraft workspace, right inside Claude." The contracts are the ones held in your SpotDraft workspace, and Claude is where you search them, review them and manage them. The listing has an "Add to Claude" button and names 24 tools that come with the plugin, among them `get_contract_list`, `get_contract_details` and `create_contract_approvals`.